**We're migrating off SPIRE to a commercial SPIFFE product. Does Anthropic's token lifetime cap go away?**

*I had it filed in my head as a SPIRE quirk.*

The cap follows you to the new product. Anthropic's token-exchange endpoint performs the check, and it applies to every SPIFFE implementation. In Workload Identity Federation, each federation issuer (the token issuer you register with Anthropic) has a configured maximum lifetime, 1 hour by default. Any identity token whose lifetime exceeds that maximum is rejected, whichever software signed it. During the migration, look up the lifetime your new product gives its JWT-SVIDs (SPIFFE's signed JWT identities) and set it at or below the issuer's maximum.